Dynamic workflows, the Claude Code research preview that Anthropic announced on May 28, 2026, are aimed at jobs too big for one agent in one pass. Anthropic names two examples of such work. One is a bug hunt across a whole service, and the other is a migration that touches hundreds of files. For jobs like these, Claude writes an orchestration script and spreads the work over parallel subagents.